**Zoom Video SDK for Windows: key features**

The Zoom Video SDK for Windows has ten key features, according to the video-sdk/windows skill in the partner-built Zoom plugin for Claude. They are session management (join, leave and manage video sessions), raw video capture and injection in YUV I420, raw audio capture and injection in PCM, screen sharing, cloud recording to Zoom cloud, live streaming to RTMP endpoints, chat, a command channel for custom command messaging, live transcription, and C# support with full .NET Framework integration.